A data team's `SessionEnd` hook, a script that Claude Code runs as a session closes, uploads test reports and needs about 20 seconds. Lucía notices that reports from cloud sessions on her own hosts often arrive incomplete.

Those sessions run under the Claude Code self-hosted runner, available in public beta on Team and Enterprise plans. After a session ends, the runner waits for the Claude process to exit cleanly and then force-kills it. The wait defaults to 5 seconds, and `--session-stop-grace-sec <n>` changes it. Raising the value is the fix when the child process's own `SessionEnd` hooks need more time:

```bash
--session-stop-grace-sec 30
```

The environment variable counts in milliseconds, so the equivalent is `SELF_HOSTED_RUNNER_SESSION_STOP_GRACE_MS=30000`. If Lucía sets both, the flag takes precedence. Unlike most duration flags on the runner, this one has no maximum.